The message `Chat conversation not found`, sent with 404 `not_found_error` by the Claude Compliance API, says that the ID in the path matches no chat readable through the API. It is not proof of deletion. The chat might have been hard-deleted by an earlier Compliance API call or removed by the organization's retention policy, but it might also belong to an organization that the calling key cannot read. Confirm the ID against a recent `claude_chat_created` or `claude_chat_viewed` activity in the Activity Feed.